**Which environment variables should I set on my App Engine app so the Anthropic Python client can use federation, and does `messages.create` change?**

Anthropic's Google Cloud example for Workload Identity Federation reads four variables and passes them to `WorkloadIdentityCredentials`. The workspace ID comes through `os.environ.get`; the other three use direct lookup. The `messages.create` call is an ordinary one.

```python
import os
import anthropic
import google.auth.transport.requests
import google.oauth2.id_token
from anthropic import WorkloadIdentityCredentials


def fetch_google_identity_token() -> str:
    request = google.auth.transport.requests.Request()
    return google.oauth2.id_token.fetch_id_token(request, "https://api.anthropic.com")


client = anthropic.Anthropic(
    credentials=WorkloadIdentityCredentials(
        identity_token_provider=fetch_google_identity_token,
        federation_rule_id=os.environ["ANTHROPIC_FEDERATION_RULE_ID"],
        organization_id=os.environ["ANTHROPIC_ORGANIZATION_ID"],
        service_account_id=os.environ["ANTHROPIC_SERVICE_ACCOUNT_ID"],
        workspace_id=os.environ.get("ANTHROPIC_WORKSPACE_ID"),
    ),
)

message = client.messages.create(
    model="claude-opus-5-6",
    max_tokens=1024,
    messages=[{"role": "user", "content": "Hello from App Engine"}],
)
```

The provider function supplies the Google identity token that the SDK exchanges for a Claude API access token.